An agent working with a local, containerized Azure SQL Database engine may need to run it and connect to it, then migrate, scaffold, build RAG (retrieval-augmented generation), wire CI (continuous integration) and go local-to-cloud. Those seven tasks are the ones Microsoft's listing in the Claude plugin marketplace says its agent skills teach. The plugin that carries the skills is named Azure SQL Developer.